To receive callbacks from a Zoom Windows Meeting SDK feature, a developer writes a listener class, implements every pure virtual method it inherits, and adds logging to see when events fire. This advice comes from the Zoom plugin's guide in anthropics/knowledge-work-plugins. The base class is found in the feature's header under a name shaped like `I[Feature]Event` or `I[Feature]CtrlEvent`, as in this chat example:

```cpp
class IMeetingChatCtrlEvent {
    virtual void onChatMsgNotification(IChatMsgInfo* chatMsg) = 0;
    // ... more methods
};
```

Actions and queries live in a separate interface in the same header, named `I[Feature]Controller`.